Developer satisfaction surveys are one way that teams measure agentic coding's impact, according to Anthropic's guide "Scaling agentic coding across your organization". They capture reduced time spent on repetitive tasks and increased time spent on more thoughtful design work. Cross-team collaboration, a second measure in the guide, shows up as less reliance on developers to prototype and test products before deployment.